**How to audit hard-coded model names in a Claude API codebase**

Old repositories collect model strings in config files, tests and scheduled jobs. This procedure finds the stale ones.

**Step 1. Collect every model string.** Search source files, environment files and deployment settings, and list each distinct value along with the service that uses it.

**Step 2. Flag known old families.** Anthropic retired the Claude 1 and Claude Instant models on November 6, 2024. On January 21, 2025, it announced the deprecation of three more: Claude 2, Claude 2.1 and Claude Sonnet 3. Those are different events. The November date was a retirement, and the January date was a deprecation announcement. Any of these names belongs on the replacement list.

**Step 3. Validate the rest with the Models API.** It validates model IDs, so it can test each string you collected. No beta header has been required since the December 17, 2024, release.

**Step 4. Resolve aliases.** Where a string is a model alias, the Models API returns the canonical model ID behind it. Record both, so that two services using different strings for one model show up as the same dependency.

**Step 5. Pick replacements.** Query the Models API for the available models and choose from that result.

**Step 6. Measure representative prompts.** The Token counting API reports how many tokens a message contains before it goes to Claude. Token counting was introduced on November 1, 2024, and shed its beta header on December 17, 2024. Run your largest prompts through it as part of the switch.